The philosophy of Ralph, as stated in the README of the Ralph Loop plugin for Claude Code, has four principles. "Iteration > Perfection" means not aiming for perfect on the first try and letting the loop refine the work. "Failures Are Data" holds that "deterministically bad" failures are predictable and informative and can be used to tune prompts. "Operator Skill Matters" says that success depends on writing good prompts, not just having a good model. "Persistence Wins" means trying until success, with the loop handling retry logic automatically.